**Does the choice between a setup token and our own certificates decide whether `tunnel-client` has to trust the forward proxy?**

It doesn't. In a Claude Enterprise MCP tunnel behind a TLS-intercepting forward proxy, your inspection choice alone decides this for `tunnel-client`. If you inspect all connections, the image needs the forward proxy's certificate authority (CA) certificate added, both on a setup-token install and on one that uses your own certificates. If the tunnel client is exempt from inspection, leave `tunnel-client` as published.

Avoid rebuilding it "just in case." Trusting the CA lets the forward proxy read tokens. With everything inspected, it can read the connect token, so choose that option only if you trust the forward proxy with both the setup and connect tokens.